**Q: I want to look at competitors' ads from the terminal. What does the QuickDesign CLI give me for that?**

Spy Brands, the `spy` command group in `@quickdesign/cli`, queries QuickDesign's competitor ad library. It has seven commands:

- `brands [--search] [--limit]` lists or searches brands.
- `brand <brandId>` fetches one brand.
- `brand-ads <brandId> [--status] [--sort] [--limit]` lists a single brand's ads.
- `best-ads [--limit] [--category-id] [--status]` returns top ads across brands.
- `search <query>` is a convenience alias for brand search.
- `trending` shows the trending feed.
- `for-you` shows a personalized feed and requires authentication.

```bash
quickdesign spy brands --search "Kizik" --human
quickdesign spy brand-ads <brand-id> --status active --sort most_impressions --limit 5
```